**Does my `tool_result` message start a new turn when a server tool was also requested? I'm trying to model conversation state correctly.**

No. In a Claude API turn that mixes a server tool (run by Anthropic) with a client tool (run by you), one assistant turn spans both requests. The API attaches your `tool_result` blocks to that still-open turn, runs the deferred server tool, and lets Claude continue.

For a server tool that Claude called directly, the second response opens with the result block answering the earlier `server_tool_use` `id`, such as a `web_fetch_tool_result`. Newly generated content and a fresh `stop_reason` follow. The `server_tool_use` block isn't repeated, so pair the two by `tool_use_id`. Store the exchange in order: first assistant response, your results, second assistant response.